**Q: I'd love to see how one company splits Claude Tag's work across channels. What does Kikoff do?**

Kikoff is a fintech startup that helps consumers build credit, solve liquidity needs and achieve financial security. Anthropic's "The Claude Tag guide for startups" says Claude Tag is the first responder in Slack triage channels across Kikoff, including these:

- In #deploys, Claude decides what to watch after each release and flags anything it broke.
- In #alerts-ci, Claude finds out why a build failed and proposes a fix as a draft PR.
- In #alerts-sentry-backend, Claude takes the first pass on Sentry exceptions and crashes.
- In #dog-fooding, Claude investigates what employees flag while dogfooding and tags the right owner.
- In #support, Claude takes the first pass on support tickets.